Creating agents, updating sessions and running inference from a single principal on Claude Platform on AWS requires more than `AnthropicInferenceAccess`, which has no Claude Managed Agents write actions. The managed IAM policy that closes the gap keeps all of the inference actions and adds every Managed Agents action for agents, sessions, environments, vaults, memory stores, webhooks and self-hosted environment work, together with a conditional `AssumeConsole` for opening the Claude Console. Its name is `AnthropicLimitedAccess`.